`str_replace_based_edit_tool` is the tool name under which Claude sends Text Editor Tool requests when the version is `text_editor_20250728`, the version for Claude 4 and later models. Each tool use request names a command, and the developer's implementation has to handle all four: `view`, `str_replace`, `create` and `insert`. A Python handler recognizes these requests by name:

```python
if tool_name == "str_replace_based_edit_tool":
    command = tool_input.get("command", "")
```

The older version, `text_editor_20250124`, uses a different tool name, `str_replace_editor`.